Tomás writes a newsletter for a local makerspace and is preparing a short piece on desk gadgets that react to an AI assistant. He wants to know why an AI company would open its desktop app to homemade hardware, and he wants the company's own words.

Anthropic gives its reason in the README of the GitHub repository anthropics/claude-desktop-buddy: "We've been impressed by the creativity of the maker community around Claude - providing a lightweight, opt-in API is our way of making it easier to build fun little hardware devices that integrate with Claude."

The API in question works over BLE (Bluetooth Low Energy) and connects Claude Cowork and Claude Code in the macOS and Windows apps to maker devices. It is available only in developer mode, is meant for makers and developers, and isn't an officially supported product feature.